`allowed_domains` and `blocked_domains` limit what the `web_search` and `web_fetch` tools can reach in Claude Managed Agents. They are set in a tool's entry under `configs` of the built-in toolset, and each entry uses one or the other. Values are plain hostnames, and a hostname also covers its subdomains.

```json
{"type": "agent_toolset_20260401",
 "configs": [{"type": "web_search", "name": "web_search", "allowed_domains": ["example.com"]},
             {"type": "web_fetch",  "name": "web_fetch",  "allowed_domains": ["example.com"]}]}
```